**User type vs bot type in Zoom Team Chat: which auth and endpoints go with which?**

The API Selection Guide in the Zoom Plugin's team-chat skill (part of Anthropic's knowledge-work-plugins repository) lays out two fixed pairings:

- **User type**: Team Chat API, User OAuth, endpoints under `/v2/chat/users/...`
- **Bot type**: Chatbot API, Client Credentials, endpoint `/v2/im/chat/messages`

Each path is a package. Once you decide that messages should come from a signed-in person, you need User OAuth and the `/v2/chat/users/...` routes. If they should come from your bot, you need a Client Credentials token and `/v2/im/chat/messages`. The guide asks you to settle this choice before writing code.